**Troubleshooting: an agent keeps working after its Google Cloud access was revoked**

*Applies to:* Claude Managed Agents on Claude Models on Google Cloud (Anthropic managed).

*Symptom.* An administrator takes Google Cloud access away from a user or service account. A session which that identity created is still running, or one of its scheduled deployments (a beta feature) continues to run on schedule.

*Cause.* This is the expected behavior. The access check happens at the moment a session or deployment is created, and it isn't repeated while the work runs. A running session therefore outlives its creator's access. A scheduled deployment does too, since it doesn't look at the creator's access again on each scheduled run.

*Fix for a running session.*

1. Send a `user.interrupt` event to the session. Don't follow it with a `user.message` event.
2. Watch the session's status until it becomes `idle`.
3. Archive or delete the session if nobody needs it anymore.

The last step is conditional. A session that you still want can stay in place once it is idle.

*Fix for a scheduled deployment.* Act on the deployment itself: pause it, update it or archive it. Removing more permissions from the creator won't help, because the scheduled runs don't re-check that identity's access.

*Prevention.* Two routine events leave work like this behind: removing a user and rotating a service account. Each time one of them happens, go through the sessions and deployments that the affected identity created. Decide for each whether it should continue, and stop the rest with the steps above.